The largest client of a subtitle-proofreading app, a streaming studio, asks whether storage can sit in the studio's own cloud account instead of the vendor's. The app runs on Claude Platform, and its developer isn't sure who would build what.

Enterprise Frontier Safeguards (EFS) supports this arrangement: a customer can hold their own Amazon S3 or Google Cloud Storage bucket. The work divides like this:

- The vendor, as the platform organization, registers the studio's bucket. It sets the studio's user profile at that moment, because the profile can't be added later.
- The studio creates the bucket and any key.
- The vendor then links a workspace to the studio.

During the beta, the vendor talks to its Anthropic account team before it attaches the bucket or registers a key.